An infrastructure engineer for a recipe-scaling product sold to commercial bakeries treats AWS accounts as disposable: attach one for a trial, detach it on Friday. Now a bakery chain is applying to Anthropic so that its prompts aren't kept, and the product calls Claude through Amazon Bedrock.

End-customer zero data retention (ZDR) on Amazon Bedrock requires linked AWS accounts, and a platform can't unlink them on its own. The trial habit doesn't carry over.

Scope is the other constraint. ZDR there can cover the whole account, while Anthropic's approval applies to particular end customers. The engineer therefore asks the account team how to send approved customers' traffic. That contact should come before the Platform Zero Data Retention terms are accepted, as access might need setting up first, and the chain's user profile and enrollment link are still created from a Claude API organization.